# Study questions: why the steps come in this order in Linked billing

Linked billing is a beta Claude API feature that bills a product's Claude usage to each customer's own Claude organization. An OAuth app has an operator service account, which does the billing, and a default workspace, where requests with customers' access tokens run. Two procedures for changing them depend on sequence.

**The operator was archived. What happens before any unlinking?**
You agree on a time with each customer. Every one of them has to link again, and that takes someone there with the Admin or Billing role.

**Why are customers unlinked in the Console and not through the API?**
The unlink endpoint needs the archived account, so it can't do the job.

**What follows the unlinking?**
Create another service account and its federation rule, as a member of the default workspace. Open **Client authentication**, click **Change** under **Operator service account**, select the new account, and click **Change service account**. Make the back end authenticate as it, then wait a few minutes before customers link again.

**Do those customers need new user profiles?**
No. They link with the existing profile. What you replace is the stored connection ID and the OAuth tokens.

**You are moving the app to another default workspace. What do you verify first?**
The operator service account must be a member of the new workspace. Then click **Change workspace** on the **Client authentication** tab, select the workspace, and click **Save**.

**Why not refresh customers' tokens right after saving?**
The change takes a few minutes to reach `auth.claude.com`. A refresh during that time can return tokens that still run in the earlier workspace, and archiving that workspace revokes its customers' OAuth tokens.